**`organization_role` is scoped to one organization**

`organization_role` states a user's built-in membership level within the organization being listed by the Claude Compliance API's List organization users endpoint. It holds one of nine values: `admin`, `billing`, `claude_code_user`, `developer`, `managed`, `membership_admin`, `owner`, `primary_owner`, or `user`. Custom role-based access control (RBAC) role assignments form an independent axis, which List roles returns.